**If I leave the Sonnet line for Opus, Haiku or Fable, do I lose context size? What else shifts?**

Context stays put. Like Claude Sonnet 5.6, the current Claude Fable 5.2, Claude Opus 5.6, and Claude Haiku 5.5 each have a 1M-token context window and 128K maximum output. Prices below are input / output per million tokens, and effort defaults are for the Claude API.

- **Claude Fable 5.2:** $8 / $40, adaptive thinking always on, default effort `high`, knowledge cutoff June 2026.
- **Claude Opus 5.6:** $4 / $20, adaptive thinking always on, default effort `medium`, cutoff October 2026.
- **Claude Haiku 5.5:** from $0.10 / $0.50, adaptive thinking, default effort `medium`, cutoff June 2026.

Adaptive thinking lets the model decide how much to think, steered by effort.